**Prerequisites for single sign-on in Claude for Government**

Connecting single sign-on, which lets Claude for Government members sign in through their agency's identity provider, has two prerequisites. The tenant needs a verified domain, and it needs a tenant administrator whose email address is at a verified domain. When no administrator meets that condition, one should be added by email address, and that person should sign in before the connection is made.